**What should my approval prompt show when a person signs off on browser toolset calls in the Anthropic Python SDK?**

Display the member, the page and the input, with every invisible character escaped, including in `tab_url`. The model may be relaying page content, and what the approver reads has to match what runs. `json.dumps` escapes all non-ASCII and control characters, so a `confirm` callback for `browser_toolset_20260801` can look like this, where `ask_user` is your way of asking a person:

```py
import json
from anthropic.tools.browser import BetaConfirmContext

def confirm(context: BetaConfirmContext) -> bool:
    if context.member not in {"javascript_exec", "file_upload"}:
        return True
    page = json.dumps(context.tab_url) if context.tab_url else "an unknown page"
    return ask_user(f"Allow {context.member} on {page}?\n{json.dumps(context.input.to_dict(), indent=2)}")
```

Members outside that set are approved without a prompt.